Each side of a Claude Managed Agents workload authorization grant exchange (beta, by request) has a URL of its own. The organization whose agents want an access token for your MCP server is named by a URL that belongs to Anthropic, and that one is the customer issuer. The OAuth authorization server that you operate and that verifies the grant is named by a second URL, known as your server's issuer.